**An alert that blames the script too quickly**

Grace wrote the script that launches runners for a university research computing group, and she wired a pager alert to every retry that names it. Some pages arrive during routine orchestrator restarts.

Her script is the `spawn-runner` hook of a Claude Code self-hosted environment (public beta on Team and Enterprise plans), and the alert fires when `CLAUDE_RUNNER_SPAWN_REASON` is `hook_failed`. That variable needs Claude Code v2.1.318 or later on the orchestrator, the process that runs the hook.

`hook_failed` means the orchestrator reported that the previous spawn request failed and can be retried. The hook may have exited 1, or it may still have been running when `--hook-timeout` ended. The value is identical when the orchestrator returns a request to Anthropic without running the hook at all, for example while it is stopping. Grace can't conclude from the value alone that her script misbehaved.